**Q: I cloned a repo and opened it in VS Code, and Claude Code asked whether I trust the folder. What happens if I say no?**

Declining leaves the folder's settings and MCP servers unused, so the configuration that came with the repository isn't applied. The question is the Claude Code trust prompt, which Claude Code 2.1.323 (November 12, 2026) added to the VS Code extension. It appears before the first session in a folder that you haven't trusted, and a fresh clone is a typical case. If you decline and later notice that the project's MCP servers or its settings aren't in effect, that choice is the explanation, because both stay unused for a folder whose trust prompt was declined.